**A click's coordinates don't reveal its effect**

Knowing that Claude wants to click a certain point on a desktop says nothing about what lies under that point. Approval code for Anthropic's beta computer toolset (Python and TypeScript SDKs) works under this constraint, so choose which tools need approval based on the applications Claude can reach on the desktop. The screen is absent from what the SDK hands over: the `confirm` callable is given only the tool and its input.